**Q: Returns sounds policy-heavy, so I assumed the single-agent-loop-kit support-desk audit left it as its own subagent. Did it?**

A: It didn't. In the plan from the example's `as-tool` run, audited 2026-10-09, returns got the verdict `fold`, which moves its work into the single loop. The plan describes returns as a four-step procedure over three API calls with nothing that needs its own context. It read ~2,700 input tokens per call and appeared in 25% of traces. The account subagent got `fold` as well, being "Two sentences of prompt over three API calls", at ~1,060 input tokens per call and 15% of traces. Confidence was high for both verdicts.